When users are waiting on a response and the speed of the output matters more than the bill, Claude Fable 5.2 has an option worth evaluating. Messages API requests to `claude-fable-5-2` can get faster output through a feature called fast mode. The extra speed isn't free, since fast mode is billed at premium pricing, so a team should account for that before using it.